Anthropic's branding rules for Claude Managed Agents (beta) reach beyond wording to the way a product looks. Two visual items are not allowed in a partner's product: ASCII art that is Claude Code-branded, and visual elements that mimic Claude Code. These appear on the same list as the disallowed names, such as "Claude Code" and "Claude Cowork". A product can use a permitted label like "Claude Agent" and still break the rules through its graphics.